**Pre-release checklist for a Zoom Meeting SDK integration**

The checks below draw on the Meeting SDK Signature Playbook, a reference that ships with the partner-built Zoom plugin for Claude in the anthropics/knowledge-work-plugins repository. They are useful before moving an integration from a local machine to production.

1. **Confirm where signing happens.** The playbook allows signature generation on the server only. The SDK Secret must never be shipped to a browser or an app.
2. **Review the payload.** A typical signature payload, according to the playbook, has fields such as these, where `mn` is the meeting number:

```
sdkKey
mn
role
iat
exp
tokenExp
```

3. **Check the time values.** Keep `iat` and `exp` reasonable and allow for clock skew, the gap between a server's clock and the correct time. The playbook stresses that server time matters.
4. **Compare local and production settings.** When an integration works locally and breaks in production, the playbook's usual suspects are different environment variables, a different secret, or clock skew on the production server.
5. **Check the passcode key on the Web.** With Web Client View (`ZoomMtg.join`), the key is `passWord`, written with a capital W. For a meeting that has a passcode, leaving the key out or misspelling it makes the join fail, and the playbook warns that the failure looks like auth trouble.